**Q: I added `on('telemetry.log', hook)` to my Claude Code mod, and now `claude plugin validate` rejects it. What did I miss?**

The filter. In a mod, a telemetry hook has to be registered with `{ to: 'collector' }` as the second argument to `on`. Without it, the mod fails `claude plugin validate`. Register it like this:

```js
on('telemetry.log', { to: 'collector' }, hook)
```

`telemetry.log` fires when a telemetry record is about to be logged. Passing validation doesn't mean the hook runs everywhere: in sessions that load the built-in guard, such as on a Team or Enterprise login, a user-installed mod's telemetry hook doesn't run on Claude Code v2.1.328 or later. There, the organization's administrator has to install the mod as the organization's own.